**How should my handler treat `pause_turn` when I build message-thread requests by hand in Python?**

On a Claude message thread (beta), resume with a continue request from the paused response's `id` and an empty `messages` list. Here `paused` is that response, and the fixed fields match the create request:

```python
resumed = client.beta.messages.create(
    model="claude-opus-5-6",
    max_tokens=1024,
    messages=[],
    thread={"type": "continue", "previous_message_id": paused.id},
    betas=["message-threads-2026-08-12"],
)
```

Hold back any new `user` message, because the API rejects one while the turn is paused. If the resume returns a 404 error, send a new create request with the full conversation, including the paused response. These steps assume that the request doesn't enable Resumable Messages, another beta. With that feature on, different steps apply after a `max_tokens`, `server_timeout` or `pause_turn` stop.